**Run setup** is the step where a certificate authority (CA) replacement on a Claude Enterprise MCP tunnel resumes after setup stops at the limit of two certificates. Make room on the tunnel first, then pick up at that step with the old CA fingerprint from your records. Don't begin the procedure over from its first step.